**`eager_input_streaming` moves the failure and does not cause it**

`eager_input_streaming` is the Claude API tool flag that streams input fragments as they are generated, skipping server-side buffering and validation. It does not create malformed tool parameters. Under the buffered default, the server would have delivered the same broken parameter as a single string value. Eager mode shifts that failure to the client, which then has to detect it by validating the input before running the tool.